Some self-hosted environments issue no per-session token, and on those the runbook for the anthropics/claude-quickstarts sandbox demos says to run the baseline `docker/` demo. Two other demos, `docker-memory/` and `openshell/`, give each sandbox a per-session token as its credential, and memory depends on it. Without a token the sandbox would have nothing to authenticate with, so their `on-work.sh` script exits 1. The log line that identifies this case is `carried no per-session secret`.